auxi, the Claude marketplace plugin that can check a PowerPoint deck against brand guidelines and fix off-brand fonts and colors, lists these seven tools among its set:

```
brand_check
checker_scan
checker_fix
change_fonts
edit_colors
get_presentation_colors
get_theme_info
```

They sit alongside the plugin's other listed tools, and all of them require the auxi add-in to be running in PowerPoint with a presentation open.